**Designing my `tool_call` handler for Inference hooks. Can it approve the calendar lookup but reject another call from the same Claude response?**

It can't split them. The `tool_call` event takes a single verdict, and that verdict covers all the tool calls in the response. Evaluate the calls as a set and answer allow or deny for the whole group.

The event fires when Claude's response contains tool calls, before any of them runs, so your AI security server (the HTTPS service that your Claude Enterprise organization or its vendor operates) decides ahead of execution. It fires only in organizations that have **Validate tool calls** on, and it also needs **Check prompts and tool calls**, which is on by default.